**A practice drill stalls on one name**

During a rehearsal for account takeovers, a developer at an animation studio logs out every leader in turn. The studio director's account is refused, so he asks another owner to try the button in the admin pages. That route is closed as well.

The director is the primary owner of the studio's Claude Enterprise organization. For that one member, the Admin API's beta endpoint `POST /v1/organizations/users/{user_id}/sign_out` returns 400 with the error code `cannot_sign_out_primary_owner`, even with a valid `write:members` key. The **Sign out everywhere** action on the Members page can't target the primary owner either, whoever in the organization tries it.

The drill needs a manual step: the primary owner opens their account settings in claude.ai and signs out their own sessions. The key can sign out every other member.